# Decision guide: can an `environment_updated` activity answer your question?

The Claude Compliance API (`GET /v1/compliance/activities`) emits an `environment_updated` activity when an environment is edited, with one typed entry in `updates` per field-level change. Use this guide to judge whether the activity holds the answer you need.

| Question | Entry type | Answerable? |
|---|---|---|
| Was the environment renamed? | `name` | Yes, the entry's presence shows it. |
| What is the old or new name? | `name` | No, the name is never recorded. |
| What does the description now say? | `description` | No, the entry shows only that it changed. |
| How many environment variables were added, removed or given a new value? | `environment_variables` | Yes: `num_added_keys`, `num_removed_keys`, `num_changed_keys`, with totals in `previous_num_keys` and `current_num_keys`. |
| Which variable changed, and to what? | `environment_variables` | No, names and values are never recorded. |
| How many packages are installed? | `packages` | Yes: `previous_num_packages` and `current_num_packages` count distinct specs across every package manager. |
| Which package was upgraded? | `packages` | No, the specs are never recorded. |
| Is the live init script the one from this event? | `init_script` | Yes, by comparing SHA-256 digests. |

Two rows need extra care. For packages, a version change counts as one removed and one added, so it raises both `num_removed_packages` and `num_added_packages` by one.

For the init script (the setup script in Claude Code), the activity never stores the script. The digest still lets an auditor match an event to the live script, and it exposes a replacement script of identical length that a size comparison would miss.